**Which event types do I check in the Anthropic Python SDK to tell Claude's thinking titles apart from its answer?**

Check `event.type`. A `"thinking"` event holds a title in `event.thinking`, and a `"text"` event holds answer text in `event.text`. Titles are short status lines about Claude's current work. They are in beta, so use `client.beta.messages.stream` with the beta name, shown here with Claude Opus 5.6:

```python
client = anthropic.Anthropic()

with client.beta.messages.stream(
    model="claude-opus-5-6",
    max_tokens=16000,
    betas=["thinking-display-titles-2026-12-01"],
    thinking={"type": "adaptive", "display": "titles"},
    messages=[
        {"role": "user", "content": "Plan a phased rollout of a new search index."}
    ],
) as stream:
    for event in stream:
        match event.type:
            case "thinking":
                print(event.thinking, end="", flush=True)
            case "text":
                print(event.text, end="", flush=True)
```

Every title ends in a newline, which is why `end=""` still prints one per line.